An engineering director at a game studio wants spending figures for Claude Code on a vendor dashboard. His operations group wants a more detailed record on its own internal collector. The two audiences need different data from the same Claude apps gateway.

In `gateway.yaml`, each destination under `telemetry.forward_to` opts into `metrics`, `logs`, and `traces` independently, and the default is metrics only:

```yaml
telemetry:
  forward_to:
    - url: https://otlp.vendor.example.com
    - url: https://otel-collector.internal.example.com
      metrics: true
      logs: true
```

Here the vendor gets metrics alone. Metrics are aggregate counters such as token counts, cost, and session counts. Logs and traces can carry full Bash commands, tool inputs, and file paths, covering anything Claude Code does on a developer's machine. Enable those two signals only on destinations with the access controls and retention policy such data warrants.